**`$client->models->list()` returns a page (Claude API PHP SDK)**

`$client->models->list()`, like any list call in the Claude API PHP SDK, returns a page object rather than a plain set of items. Iterating that page directly with `foreach` produces pages. Two methods on it give access to items: `getItems()` covers only the current page, and `pagingEachItem()` fetches every item.

```php
foreach ($client->models->list()->pagingEachItem() as $model) {
    echo $model->id, "\n";
}
```